**Decision guide: which QuanterLab capability fits the task**

The Claude marketplace on claude.com carries a listing for a trading plugin named QuanterLab. The questions below match a user's goal to what that listing says the plugin does. One condition applies to every answer: the work goes through the user's own QuanterLab account.

*Is the starting point a trading idea expressed as a rule?* QuanterLab lets users test trading rules in words, so the rule is stated in language.

*Does the rule need to face unfamiliar data?* According to the listing, the plugin checks rules "on years they never saw," meaning periods that the rules have not met before.

*Is the goal to find candidates?* The plugin can scan an index for them. An index here is a defined set of securities.

*Has a strategy already been saved?* QuanterLab runs a user's saved strategies.

*Should a strategy be watched as a practice trade?* The plugin can follow one strategy as a "simulated paper trade." Paper trading means tracking a trade as a simulation rather than with real money.

A user who has both a new rule and a saved strategy would draw on different capabilities for each: testing and checking for the rule, running and paper trading for the strategy.